A wedding planning startup intends to reuse an old server for a fresh deployment someday. Its folder still holds the keys from when it connected Claude to the vendor directory, and the machine has several folders called `data`.

The last step in removing one install of a Claude Enterprise MCP tunnel is deleting its credentials, so that a new install doesn't use the certificate authority (CA) again. Work on the departing install only. If you moved the CA to an added host, check that it is on the new first host before deleting `data/`.

On Docker Compose, give the full path, which protects other directories with the same name:

```bash
sudo rm -r /path/to/mcp-tunnel/data
```

Backups follow a separate condition. Delete any backup of these credentials when no install uses the CA.